Hyejin, a children's book illustrator, rated three of her spreads and gave one a high mark for originality that she could barely defend. She moved on quickly, a little uncomfortable.

The reflection at the end of Claude Academy's Creative Value Lens lesson, in the AI Fluency for Creative Work course, asks her to return to that moment. After learners rate their pieces on Expression (the experience produced), Connection (the relationship facilitated), and Distinctiveness (what makes the work unlike any other), the reflection poses two questions. The first asks which rating was hardest to justify, and whether the difficulty lay in the work or in one's honesty about it. The second asks which dimension would hurt most if it changed without the creator noticing. Hyejin can answer the first about her shaky Distinctiveness rating, then choose among all three dimensions for the second.